When a marketplace plugin is passed over during a SHA refresh, the useful information is which plugin it was and why its pin did not advance. The `bump-plugin-shas` action in the `anthropics/claude-plugins-community` repository reports both in two fields, `name` and `reason`, and collects the `{name, reason}` objects into a JSON array. The output that carries this array is `skipped`, the counterpart of `bumped`, which lists the entries that were updated.